A chat interface built on Claude API streaming might show a busy indicator while a reply is being generated, which requires one signal for the start and one for the finish. The start comes from the event that is sent once at the beginning with the message metadata, named `message_start`. The finish comes from the event that is sent once at the end to mark the message as complete, named `message_stop`. In the Python SDK:

```python
for event in client.messages.create(
    model="claude-opus-5-6",
    max_tokens=64000,
    messages=[{"role": "user", "content": "Tell me a joke"}],
    stream=True,
):
    if event.type == "message_start":
        busy = True
    elif event.type == "message_stop":
        busy = False
```